**Q: Can the Claude analytics cost API separate long-context spend from the rest?**

Yes. Add `context_window` to `group_by[]` on Get Cost By Dimension, a beta endpoint that needs an API key with the `read:analytics` scope or an Admin API key. Each row's `group.context_window` then gives the context-window pricing tier, either `"0-200k"` or `"200k-1M"`.

```bash
curl -G https://api.anthropic.com/v1/organizations/analytics/cost \
    -H 'anthropic-version: 2026-10-21' \
    -H 'anthropic-beta: analytics-usage-cost-2026-08-24' \
    -H "Authorization: Bearer $ANTHROPIC_API_KEY" \
    -d 'starting_at=2026-09-01T00:00:00Z' \
    -d 'group_by[]=context_window'
```

Without that grouping, the field is always null. Even in a grouped report your code should handle null, because some cost has no context-window tier at all. Code execution is one such case, and its rows come back with `context_window: null`.